Bringing an existing Azure Key Vault key to Claude's customer-managed encryption keys (CMEK) takes one addition up front, built from your Anthropic organization ID. Find that UUID in claude.ai under **Organization settings** on the **Organization and access** page, or in the Claude Console's Organization settings. Write it in lowercase and without `org_` in front. It then takes the place of `<ORGANIZATION_UUID>` in `anthropic-org-<ORGANIZATION_UUID>=true`, which is the organization tag.